On Amazon Bedrock (bedrock-runtime), InvokeModel is the only route to mid-conversation system messages in the Claude Messages API. A mid-conversation system message is an entry with `role: "system"` appended to the `messages` array, which adds an operator instruction partway through a conversation without editing the top-level `system` field. The Converse API on bedrock-runtime does not support these entries, so an application that needs them must send its requests through InvokeModel.